Pinpointing a requirement for a nonconformance report takes a different locator for each document type. A clause number such as AS9100 8.5.1 identifies a standard clause, drawn from the plant's certified standards as recorded in `## Plant context`. The flowed-down line identifies a customer purchase-order requirement, found in the ERP or the PO document. A section number serves for an internal specification among M365 controlled documents, while a customer drawing in the M365 document library calls for the page, view or datum, and the feature. These pairings are set out by ncr-writeup, a skill in Anthropic's Claude for Manufacturing plugin.